When the Claude API reference demonstrates retrieving an RBAC (role-based access control) Group, it sends the API key as a bearer token, meaning the key follows the word `Bearer` in a request header:

```bash
curl https://api.anthropic.com/v1/organizations/rbac_groups/$RBAC_GROUP_ID \
    -H 'anthropic-version: 2026-10-21' \
    -H "Authorization: Bearer $ANTHROPIC_API_KEY"
```

The header used for this is `Authorization: Bearer $ANTHROPIC_API_KEY`. The request targets Get RBAC Group, a beta organization endpoint that only Claude Enterprise organizations can use.